**Our inventory writes IPv6 in uppercase. Will the Claude IP allowlist echo entries back exactly as I sent them?**

Expect different strings. The Admin API for the IP allowlist (beta) normalizes each range before storing it:

| Sent | Stored |
| --- | --- |
| `2001:DB8:0:0::/48` | `2001:db8::/48` |
| `203.0.113.5` | `203.0.113.5/32` |
| `203.0.113.5/24` | `203.0.113.0/24` |

A plain text comparison between your inventory and the stored list will report differences that aren't real, so compare against the normalized form.

Each response also carries `ip_ranges_version`, a value that identifies the list. It depends on the ranges alone: two identical lists have the same version, whether the allowlist is on or off. That means the version won't tell you if the allowlist is on. Read `enforcement.type` for that.